**Q: A cron job kicks off our Claude Managed Agents session. When a tool call stops and waits for permission, what should the script reply? Approving seems like the way to keep it moving.**

Reply `deny`. Under the `auto` permission policy in Claude Managed Agents (beta), a tool call can pause until your application approves or rejects it, and the event loop that streams the session's events is where that decision gets sent. A cron-driven run has no person watching it, and for unwatched runs the answer is `deny`. An event loop should never be written to send `allow` for every paused call, whether it runs on a schedule or not. In the PHP SDK, you can spot a paused call on `agent.tool_use` and `agent.mcp_tool_use` events whose `evaluatedPermission` equals `'ask'`.